On `workspace_created_incomplete`, stop and don't repeat the create request. This Admin API response, which you may meet while setting up customer-owned storage for Enterprise Frontier Safeguards (beta), means the workspace already exists, and a second create makes a second workspace. Follow the response's message, which usually says to update the workspace named in `error.details.workspace_id`. An organization with Legacy Zero Data Retention (ZDR) is the exception: when the message says to update, archive that workspace and create a new one instead.